Felix's travel-booking chat re-enabled its "done" state as soon as a turn ended, then flickered back to busy when another message the customer had already sent began processing. He had tried a two-second delay to hide the flicker. The chat is built on the Claude Agent SDK for TypeScript, and version 0.3.243 added an optional `queued_turn_count` to result messages. It gives the number of queued user sends still pending when the result was produced, so a host application knows whether another turn and result will follow. Felix removes the delay and reads `queued_turn_count` on each result. When it is above zero he keeps the busy state and waits for the next result. The field is optional, so his code tolerates results that omit it.